Nonprofits that prefer a webinar format have four options on claude.com. Admins handling data and policy questions can watch "Claude for nonprofits: an admin's guide to data handling and AI policy". Staff who want early results have "Claude for nonprofits: a staff guide to making Claude useful on day one". Teams ready to go past chat can pick "Claude for nonprofits: moving your workflow beyond chat", and IT setup is the topic of "Claude IT setup for nonprofits". Claude Academy links all four from its Claude for nonprofits collection.